**The example 200 response of Upload File**

The example 200 response for the Claude API's Upload File endpoint (`POST /v1/files`) is a JSON object with eight fields: `id`, `created_at`, `filename`, `mime_type`, `size_bytes`, `type`, `downloadable` and `expires_at`.

```json
{
  "id": "file_011CNha8iCJcU1wXNR6q4V8w",
  "created_at": "2025-04-15T18:37:24.100435Z",
  "filename": "document.pdf",
  "mime_type": "application/pdf",
  "size_bytes": 102400,
  "type": "file",
  "downloadable": false,
  "expires_at": "2025-05-15T18:37:24.100435Z"
}
```

Here the upload is a PDF named `document.pdf`, its `type` is `"file"`, and `downloadable` is `false` in this particular example.